**`ant apply` invocations side by side**

`ant apply` (Anthropic's `ant` CLI, 2.18.0 or later) syncs Managed Agents files to the Claude API, and its arguments decide how far a run goes:

```sh
ant apply --dry-run -v agents/summarizer.md environments/cloud.yaml
ant apply agents/summarizer.md environments/cloud.yaml
ant apply
```

The first line prints the plan with every field and changes nothing. The second prints the plan and then asks (y)es / (n)o / (d)etails, a prompt that needs a terminal. The third is for later use: it reconciles every file that `claude-lock.json`, the record of resource IDs, already tracks.